Port 7844 must be reachable outbound, on TCP as well as UDP, so that a Kubernetes cluster can connect to the tunnel edge. Port 443 TCP has to be open toward `api.anthropic.com`. These egress paths are required by Anthropic's Helm chart for MCP tunnels, a Claude Platform feature in research preview. The install also assumes that `helm` and `kubectl` can deploy to the target cluster.